**My fourth prompt revision regressed and v3 is the one I'm keeping. Do I have to delete v4 from the hillclimb report so it isn't shown as the winner?**

No, keep it and name the winner. In a `hillclimb/v2` `state.json`, the file that the hillclimb renderer turns into `report.html`, position in the `variants` array has meaning. The first entry is treated as the baseline, and the last entry is assumed to be the winner only when `summary.best_variant` is absent. Set that field to the id you want:

```json
{
  "variants": [{ "id": "baseline" }, { "id": "v1" }, { "id": "v2" }, { "id": "v3" }, { "id": "v4" }],
  "summary": { "best_variant": "v3" }
}
```

Leave the baseline at the front of the array, because the renderer identifies it by position.